**Q: Backend debugging advice in the riv2025 long-horizon coding agent demo: dead API, failing database calls. What does it say?**

The Debugging Guide in `anthropics/riv2025-long-horizon-coding-agent-demo`, Anthropic's archived AWS re:Invent 2025 demo, covers both cases under backend issues. When an API is not responding, it advises logging the incoming request's method, URL, body and headers:

```javascript
console.log('[Endpoint] Request received:', {
  method: req.method,
  url: req.url,
  body: req.body,
  headers: req.headers
});
```

When database operations fail, the guide gives the agent three actions. It should log queries before execution, check the connection status, and verify that the data types match the schema.